**The checkout scenario in the SRE agent breakout**

The SRE agent breakout of Anthropic's `agent-sdk-workshop` is built around one mock incident. The checkout service is alerting on its error rate, a deploy went out 20 minutes ago, and a runbook exists that covers exactly this situation. The agent is expected to connect those three facts and then tell the human on-call engineer what to do.